**When a Claude response is cut off partway**

An interrupted answer from Claude 4.6 and later models or Claude Mythos Preview leaves two routes. If your error-handling or incomplete-response code caught it and a repeat costs the user experience nothing, send the request again. Otherwise, write a user message that quotes the closing text of the unfinished answer: "Your previous response was interrupted and ended with `[previous_response]`. Continue from where you left off." This user-turn continuation replaces prefill, where the partial text was sent as the last assistant message, a request these models answer with a 400 error.